Two tool names, `search_cities` and `search_events`, make up the complete tool list shown for one live entertainment plugin in the Claude marketplace. Both belong to a listing whose stated purpose is discovering and exploring live entertainment experiences worldwide through Fever. The plugin that supplies this pair of tools is Fever Event Discovery.